Before an agency adopts a new advertising tool, its operations lead wants a list of exactly what comes in the package and which server it talks to. For the Realize Plugin in the Claude plugin marketplace, the listing answers under "What's included." The first entry is the Realize MCP, which connects to `mcp.realize.com`. Seven more entries follow it: `accounts` for finding accounts, `campaigns` for listing and inspecting campaigns, `diagnose-tracking` for checking the Taboola Pixel, `discovery` for looking up metadata such as audiences and time zones, `manage-campaigns` for creating and updating, `optimize-campaign` for diagnosing weak performance, and `realize-analyst` for routing natural-language questions to the right tools. His inventory therefore records one connection, to `mcp.realize.com`, and those seven named components.